**Worked example: publishing and embedding a quiz made in a Claude chat**

Marisol, on a Pro plan, has a vocabulary quiz artifact that she made in a Claude chat. It shows "Publish" where she expected "Share," which marks it as a legacy artifact. Free, Pro, Max, and Ultra plans show "Publish" on these artifacts. On Team or Enterprise, she would click "Share" and then "Share & copy link."

**Publishing.** She opens the quiz, clicks "Publish," and copies the public link. The quiz is also added to Artifacts (claude.ai/artifacts), where she can find it without going back to the original chat.

**What her readers get.** Anyone with the link can view and use the quiz with no Claude account, and a sign-up prompt appears only for features that use Claude. A reader signed in on Free, Pro, Max, or Ultra can also copy and save it, and the Claude-powered features count toward that reader's own usage limits. Should Marisol later upgrade to Team, this public link keeps working.

**Embedding.** She clicks "Get embed code" to obtain code for pasting into another website. In the Allowed domains field she lists the sites that may embed the quiz, separated by commas:

```
example.com, example.org
```

**Taking it down.** When the course ends, she considers clicking "Unpublish," which revokes access. An unpublished artifact can't be published again, so sharing the quiz next term would mean creating a new artifact. Unpublishing also permanently deletes any personal and shared storage data the quiz used.